Individual memories, the text documents inside a Claude Managed Agents memory store (beta), are capped at 100 kB apiece, roughly 25k tokens. The store as a whole accepts at most 10,000 memories. The recommended layout is many small files, each focused on one subject, instead of a few large ones. For example, formatting standards and user preferences would go under separate paths.